A dedicated workspace is what the Managed Agents MCP server (TypeScript) quickstart, in anthropics/claude-quickstarts, recommends for production. The server's Anthropic credentials can see every agent and session in their workspace, so the advice is to give the server an API key from a workspace holding only the agents it should serve. The workspace boundary then does the scoping. `ALLOWED_AGENT_IDS`, the allowlist of agent IDs that callers may reach, becomes the second line of defense.